**`build_server` in merchant-mcp-server**

`build_server` is the function that merchant-mcp-server, in Anthropic's anthropics/commerce-agents repository, provides for plugging in your own backend. It takes a backend and a memory store and returns a server that is run over streamable HTTP.

```python
from merchant_mcp_server import build_server

server = build_server(backend=MyMerchantBackend(), memory_store=MyMemoryStore())
server.run(transport="streamable-http")
```

Beyond those two arguments, the function also accepts a `MerchantAgentConfig` and a `memory_write_filter`.